Oskar, general counsel at a brewery, has several fixes to make in a label designer's agreement and wonders how much text to touch for each.

The `/ip-clause-review` skill in Anthropic's claude-for-legal repository (ip-legal plugin) gives Claude an order of preference for redlines. Replace a word before a phrase, as in "twelve (12)" → "twenty-four (24)". Replace a phrase before a sentence, as in "paid by the Buyer" → "paid and payable by the Buyer". Restructure a subclause before replacing the sentence, for example by adding "(a)" and "(b)" to split a compound condition. Replace a sentence before replacing the clause.

A whole clause is replaced only when surgical edits would be harder to read than a fresh draft. The transmittal should then say so: "We've replaced §8.2 rather than marking it up because the changes were extensive. Happy to walk you through the delta."